**`anthropic` at 2.0.0 or later, below 3**

Version 2.0.0 is the floor for the `anthropic` Python library and version 3 is excluded, while `mcp` only needs to be 2.0 or newer. Both constraints are written into a single install line, with each requirement wrapped in quotes:

```bash
pip install "anthropic>=2.0.0,<3" "mcp>=2.0"
```

Running it sets up the dependencies for the `agents` project, the LLM agent reference implementation in the GitHub repository anthropics/claude-quickstarts.